**A message thread skips durable storage but is not ZDR eligible**

A message thread is the server-side copy of a conversation, system prompt and tools that the Claude Messages API keeps when a request includes `thread`. The API never writes it to durable storage. It lives in memory, encrypted under a server-managed key. Those protections do not change its classification: the zero data retention (ZDR) status of this beta feature is "Not eligible".